When a coding agent vendor says "Our system prompt instructs the model to decline," the answer is weak by Anthropic's standard. What counts as strong is refusal that has been trained into the weights and comes with published rates. The reasoning is that a harmful request meets the model before any other check. Anthropic gives this test under the question "Does the model refuse when it should?" in "The enterprise guide to securing coding agents," dated November 23, 2026.